**Keeping commits from skipping the approval policy**

Someone who pushes straight to a repository's default branch on GitHub never opens a pull request, and that push receives no approval check. This holds for Claude Approvals even when its check is required and its policy file is enforced. Administrators close the gap in GitHub itself by requiring pull requests for the default branch, since pull requests are where the **Claude Approvals** check appears.